Claude Sonnet 5.5 can ignore instructions and reminders written by the developer when they appear after every tool result. This applies to the harness's own notices, meaning the text that the application adds during an agent loop. A harness that runs Claude Sonnet 5.5 should therefore not attach a reminder to each tool result.